**Changing a tool's name while old conversations continue**

A car-rental app executes a custom tool, `ant__check_fleet`, whenever its agent asks about available vehicles. The developer must change that name for an upgrade of self-hosted Claude Managed Agents from 0.17.0 to 0.20.0, yet some customers have sessions that stay open for days.

Releases after 0.17.0 disallowed custom tool names starting with `ant__`, and an agent with such a tool can't start sessions. The migration has three parts:

1. Create a new agent version in which the tool is named, for example, `check_fleet`.
2. Point coordinators (agents that direct subagents) and clients to that version.
3. Have clients handle both names until existing sessions end.

The app therefore routes `ant__check_fleet` and `check_fleet` to the same handler, and drops the old name once the last existing session has ended.